Priya maintains a terminal coding assistant, and a user has filed a confusing bug. He keeps a personal set of release-note instructions in his home folder, and his team's repository ships instructions under the identical name. The assistant follows one set on some days and the other set on other days.

Both sets are Agent Skills, folders that each contain a `SKILL.md` file with a `name` in its frontmatter. An agent that supports Agent Skills should apply a deterministic precedence rule when two skills share a `name`. The universal convention across existing implementations is that project-level skills override user-level skills.

Priya changes discovery so that a skill in `<project>/.agents/skills/` always wins over a same-named skill in `~/.agents/skills/`. She also logs a warning on each collision, so the user knows that his personal skill was shadowed.